Something looks contradictory to Rosa, an on-call engineer tidying up Terraform outputs. Her organization's Anthropic workspace still has External Storage attached, yet the setting for retained safety data reads `none`. She suspects that the provider returned a wrong value.

The two observations are compatible. In the `anthropic_beta_workspace` data source of the Anthropic Terraform provider, `inference_data_privacy.safeguards_storage` describes where the data that Anthropic's safeguards systems retain for the Workspace goes. The option `none` means that the organization's zero data retention applies, even if External Storage is still attached. An attachment alone therefore doesn't tell her what happens to that data. `none` also differs from `internal`, which means no External Storage, with the data going to Anthropic's storage or a cloud provider's. A recent change may not have taken effect yet, and reading the attribute requires `efs-2026-10-01` in `betas`.